# Design note: when typed text stays plain text in Claude Code

Several Claude Code input features react to ordinary characters such as `/` or `j`. Each one has a rule that limits when it takes effect.

**Position decides whether a command runs.** Completion is offered partway through a prompt: after a space, `/` plus a few letters brings up matches, as in `run the tests, then /com`, and `Tab` on a bare mid-prompt `/` lists all commands in both the fullscreen and classic renderers. Completing a name there inserts text. Claude Code executes a command itself only if the message begins with it.

**Prefixes decide what matches.** A command is suggested mid-prompt only when its name starts with the letters typed. File paths also begin with a slash, and this rule means that `/tmp/notes.md` doesn't keep a list open while you type it.

**Timing decides whether a remap fires.** In vim editor mode, the `vimInsertModeRemaps` setting turns a two-key INSERT-mode sequence into Escape, for example `{ "jj": "<Esc>" }`. The first character goes into the input normally. Only a second character pressed within one second removes it and switches to NORMAL mode, leaving neither behind. A slower second press, or a different key, leaves literal text, so a pause lets you type a word that contains the sequence.

**Origin decides whose remap counts.** User settings, the `--settings` flag and managed settings can supply `vimInsertModeRemaps`. A project's `.claude/settings.json` and `.claude/settings.local.json` cannot, and their entries are ignored. As a result, checking out a repository can't change what your keystrokes do.